**Live output from a Managed Agents session, plain curl, no SDK. How?**

Open the session's event stream. Claude Managed Agents (beta) delivers a session's events as server-sent events (SSE) in response to a GET request on `/v1/sessions/$SESSION_ID/events/stream`:

```bash
HEADERS=(
  -H "Content-Type: application/json"
  -H "x-api-key: $ANTHROPIC_API_KEY"
  -H "anthropic-version: 2026-10-21"
  -H "anthropic-beta: managed-agents-2026-04-01"
)

curl -N https://api.anthropic.com/v1/sessions/$SESSION_ID/events/stream \
  "${HEADERS[@]}"
```

The `/stream` suffix is what selects SSE. A GET on `/v1/sessions/$SESSION_ID/events` without it is the polling call for listing events. The streaming request has no body, and your own input to the agent travels separately as a `POST` to the events path. On the stream you will see events such as `session.status_running`, `agent.message` and `session.status_idle`.